To help others interoperate with a new way of carrying MCP messages, its authors are advised (SHOULD) to write down three things: connection establishment, message framing, and cancellation patterns. Three other things are mandatory (MUST) to keep intact: JSON-RPC as the message format, the protocol's message patterns, and the per-request metadata model. These are the requirements that Model Context Protocol revision 2026-07-28 places on custom transports.